What a self-hosted sandbox withholds from Anthropic is specific: the sandbox's files and processes. In Claude Managed Agents (beta) these stay on your worker, the program you run to execute tool calls. A cloud environment differs here, because its sandbox files and state do reach Anthropic. The rest is common to both options, with conversation history, tool results, skills, and memory stores going to Anthropic in each case.